**Code review: a report over Claude Code safety events**

The script analyzes OpenTelemetry records from Claude Code v2.1.307 through v2.1.311. Only those versions sent `claude_code.safety_event`, and a session stops at its next feature-flag refresh unless it doesn't fetch flags. `safety` and `decisions` are Python lists of attribute dictionaries for safety events and `tool_decision` events.

```python
proxy = [e for e in safety if e["category"] == "sandbox_network"]
hooks = [e for e in safety if e["category"] == "hook"]
```

**Comment 1: proxy refusals are undercounted.** `"sandbox_network"` means the call ran and the sandbox's network proxy refused a connection or request. `"sandbox_other"` means the same when no refused target reads as a host name or IP address. Filter on the count, a string, under any category:

```python
proxy = [e for e in safety
         if e.get("sandbox_violation_count") not in (None, "0")]
```

**Comment 2: one hook category is missing.** `"hook"` covers hooks such as `PreToolUse` or `PermissionRequest` (see `hook_event` and `reason_code`). A hook that blocked a result or the end of a turn is `"hook_review"` (see `hook_event`).

**Comment 3: some refusals exist only in `tool_decision`.** A `-p` run with neither `--permission-prompt-tool` nor `--permission-prompts none` refuses calls at a prompt whose check has no `category` value, because nobody can answer. Look for them with a join:

```python
seen = {e.get("tool_use_id") for e in safety}
unanswered = [d for d in decisions
              if d["decision"] == "reject" and d["source"] == "config"
              and d["tool_use_id"] not in seen]
```

**Comment 4: document the other gaps.** Apart from `"sandbox_network"`, `"sandbox_other"`, or `"hook_review"` events sent after they run, these calls have no safety event: approvals at uncategorized prompts, approvals by a `canUseTool` callback or `--permission-prompt-tool` tool at a prompt only a `PreToolUse` hook required, and `AskUserQuestion` or `ExitPlanMode` calls, declined or not. Read their `tool_decision` events.